**No `.stream()` in the Anthropic Java SDK?**

*Porting a Python prototype to Java, and autocomplete shows nothing called `stream`. Missing feature?*

The feature is there under another name: Java uses `.createStreaming()`. The Anthropic SDK's streaming call for the Messages API is called `.stream()`, with five languages naming it differently:

| Language | Streaming call |
|---|---|
| Java | `.createStreaming()` |
| C# | `.CreateStreaming()` |
| Go | `.NewStreaming()` |
| PHP | `->createStream()` |
| Rust | `.create_stream()` |

Whatever its name, the call does the same job: it keeps the HTTP connection alive with server-sent events (SSE) while Claude's response is delivered. Note the small spelling differences, since Java and C# use "Streaming" with different capitalization, while PHP and Rust use "Stream".